**Can I PATCH a comment or an assignee on a Zoom task to edit it in place? Seems like there should be an update call.**

No such call appears in the Zoom Tasks API inventory kept in the Zoom plugin of Anthropic's knowledge-work-plugins repository. Assignees, collaborators and comments are all nested under `/tasks/items/{taskId}`, for example `/tasks/items/{taskId}/comments`, and each of the three has GET, POST and DELETE operations only. Among the 14 operations listed, the sole update is `PATCH /tasks/items/{taskId}`, operation ID `updateTask`, which updates fields on the task itself. For the nested resources, the inventory covers fetching, adding and removing.